**Design note: measuring Claude Platform usage in an internal dashboard**

*Goal.* Show engineers the token detail of individual requests, and give managers usage and cost broken down over time.

*Request-level data.* Our service logs two items from each response of Claude's Create a Message endpoint: the stop reason and the usage object. Cache token counts and thinking token counts are both reported in that object, which covers what engineers asked to see.

*Aggregate data.* For reports we call Claude Platform's Usage and Cost Analytics API. It has endpoints for usage and for cost, and it offers dimensions and filters for shaping a report. The API uses a beta header, which our client must send. Date ranges and time buckets (the intervals into which data is grouped) are both limited, so the dashboard's date picker and granularity control must stay within those limits.

*Credentials.* The credentials for this analytics API are documented separately for each organization type and platform. We will identify our own type and platform first and provision access from the matching entry.

*Existing jobs.* Our older scripts read the legacy reports. A migration table exists for moving from those reports to the Usage and Cost Analytics API, and we will use it to port the scripts.

*Attribution.* If we later need to tie requests to profiles, Claude Platform's User Profiles support creation, updating and deletion, and the SDKs can attribute requests to a profile. Because every cloud platform sets its own rules for user profiles, that work begins with checking ours.